**MeetGeek and Its MCP Server**

Two related things carry the MeetGeek name, and it helps to separate them. The first is MeetGeek.ai, the underlying product. The second is the MeetGeek MCP Server, which appears in the Claude marketplace under the name MeetGeek.

According to the Claude marketplace listing, MeetGeek.ai is an AI-powered meeting assistant. It records, transcribes and analyzes meetings across major conferencing platforms, and the listing describes the outcome as conversations turned into "searchable, actionable knowledge." The listing uses the phrase "meeting intelligence" for what MeetGeek.ai offers in this area.

The server is the integration layer. The marketplace summarizes it as an MCP server for MeetGeek API integration, one that provides tools to manage meetings, transcripts, highlights and insights. It is built on top of the official MeetGeek API, and it gives programmatic access to MeetGeek.ai's meeting intelligence capabilities through a structured API interface. Programmatic access means that software, and not only a person working in an application's screens, can reach those capabilities.

That design matches the intended audience. The MeetGeek MCP Server is aimed at developers and organizations that want meeting data and AI-generated insights integrated directly into their own internal tools, workflows and applications. The assistant does the recording, transcription and analysis, while the server makes the resulting data and insights available to the systems that such a team builds and runs.